# Worked Example: Three Colleagues, One Product Name

A lab manager on a Team plan asks three colleagues how they use Claude Science, in order to learn who had the closed Claude Science desktop app and who has the current Claude Science, which is part of Claude.

**Priya** says, "I use the desktop one. I open the Claude desktop app, start a chat, and Claude Science is there." Her wording suggests the old product, but her description doesn't. The Claude desktop app is the app for using Claude on a computer, and it is a different program from the Claude Science desktop app. Because Priya opens Claude Science in a chat inside the Claude desktop app, she has the current version. She also mentions that the organization added it to Claude, which confirms the result.

**Tomás** says, "I ran an install command on Linux and launched it by typing `claude-science`." Both details identify the old desktop app. The same conclusion would hold if he had downloaded a separate app named Claude Science and opened that instead.

**Mei** says, "I use Claude on my phone and on claude.ai, but I'm not sure I have Claude Science at all." The current Claude Science is opened in a Claude chat on web, desktop, or mobile, so she is already in the right place. The manager sends her to claude.ai/science to see whether it is on. Since the lab is on a Team plan, Mei should ask an Owner if she can't add it, and the same advice applies on Enterprise plans.